**Command card: what to type, click and check for EFS on Google Cloud**

This card is for an engineer at a platform (a company serving Claude to its own end customers from Google Cloud) who is setting up Enterprise Frontier Safeguards (EFS), currently in beta, or Preview. Have the gcloud CLI, the `ant` CLI, `jq` and Terraform 1.9 or later installed.

| Stage | Action | Check |
| --- | --- | --- |
| Sign in | `gcloud auth login` | In the Verification Portal (portal.anthropic.com), confirm the Anthropic organization, because you can't undo a link yourself. |
| Link a project | **Linked accounts**, **Link account**, **Google Cloud**, project ID | Run the gcloud commands displayed before clicking **I've granted access**. |
| Finish linking | **Customer use**, then **Verify** | Repeat for each project you'll use. |
| Unpack the module | `mkdir module && tar -xf download.tar -C module` | The Anthropic account team sends it after approval. Check the files per `module/cms-setup/README.md`. |

Then write `main.tf` beside the `module` folder. Its `module "anthropic_cms"` block takes these arguments:

- `source = "./module/cms-setup"`.
- `project_id`, the project holding the buckets.
- `anthropic_org_id`, found in the Claude Console's organization settings.
- `contents = "records_transcripts_cases"`. Leave this in so you can review possible misuse. The bucket then holds Safety Cases, readable text copies of flagged prompts and responses, and records, meaning encrypted copies of prompts and responses.
- `buckets`, with a bucket for each region you chose.

The file ends with its output:

```hcl
output "anthropic_enrollment" { value = module.anthropic_cms.enrollment }
```

Create the buckets:

```bash
gcloud auth application-default login
terraform init
terraform plan -out=efs.plan
terraform apply efs.plan
```